`target` in a Claude federation rule names the service account that an Idira Secure Workload Access (SWA) workload acts as. An example rule for Workload Identity Federation sets it alongside `name`, `issuer_id`, `match`, `workspace_id`, `oauth_scope` and `token_lifetime_seconds`. Issuer IDs start with `fdis_`, service account IDs with `svac_` and workspace IDs with `wrkspc_`.

```json
{
  "name": "swa-prod-my-service-account",
  "issuer_id": "fdis_...",
  "match": {
    "subject_prefix": "spiffe://prod.example.com/k8s-nodegroup/ns/my-namespace/sa/my-service-account",
    "audience": "https://api.anthropic.com"
  },
  "target": {
    "type": "service_account",
    "service_account_id": "svac_..."
  },
  "workspace_id": "wrkspc_...",
  "oauth_scope": "workspace:developer",
  "token_lifetime_seconds": 600
}
```